The `--token-version` argument has its home in `docker-compose.yaml`, in the command of the `setup` service. When rotating the token of a Claude Platform MCP tunnel (research preview) with programmatic access, edit the value in that file and keep it off the `docker compose run --rm setup` command line. Stored in the file, the new value persists for future runs of the setup component.